Someone who wants to create, edit and manage Base44 apps while staying in Claude can find an integration for that purpose in the claude.com marketplace. According to the listing, those three kinds of work happen directly from Claude. The entry is the Base44 connector, and its tagline reads "Build and manage Base44 apps". Base44 itself is presented there as an AI-powered app builder.